**Three ways an MCP tunnel connection stalls**

In Claude Enterprise, a connector reaches an MCP server through a tunnel whose stack includes a tunnel client and a proxy. A connection can stall at the tunnel client, at the browser's sign-in, or at Claude's token exchange, and each stall has its own evidence. On research preview tunnels, the fixes here apply from release 3.0.0.

The first stall is capacity. A tunnel client that is refused at the tunnel's limit waits and keeps logging `relay authenticated`. Only in about the first minute of that wait does it log `relay reports this tunnel at capacity`, so the log should be read without `--since`. An older copy of that line needs no action on Helm when the pod shows `2/2` under `READY`. Otherwise, the remedy is to stop a tunnel client that isn't needed and stay below the tunnel maximum. Helm installs can lower `gateway.replicaCount` and apply the change, and those that have to run at the limit should change the rollout strategy.

The second stall happens in the browser, when sign-in redirects to a tunnel address that doesn't load. Members' browsers need a sign-in URL that they can reach. With a Tunnel OAuth configuration, that URL belongs in **Authorization endpoint**.

The third stall follows a sign-in that succeeds while the connector never connects. Usually Claude can't reach the token endpoint. The fix is to route the authorization server through the tunnel and, with an Owner, enter the route's tunnel hostname in **Token endpoint** and in any **Registration endpoint**. During a sign-in, the proxy's log should show the token request arriving and the authorization server answering it. Members then have to connect again.